# How-to: keep a PHP storefront and a Ruby back office working with one proxy

Suppose both applications call the Claude API through a proxy that reads `X-Api-Key`, and both move to the Anthropic SDK releases for API version `2026-10-21`.

**1. Confirm which clients changed.** `Anthropic\Client` (PHP, `apiKey`) and `Anthropic::Client` (Ruby, `api_key:`) now send `Authorization: Bearer <key>`, also for a key taken from `ANTHROPIC_API_KEY`. So do `Anthropic\Aws\Client` and `Anthropic::AWSClient`, including `ANTHROPIC_AWS_API_KEY`. `Anthropic\Foundry\Client` and `Anthropic::FoundryClient` send `x-api-key`, while `Anthropic\Bedrock\MantleClient` and `Anthropic::BedrockMantleClient` already used bearer tokens.

**2. Add a middleware in PHP.** A middleware is a function that can alter a request before handing it on.

```php
use Anthropic\Client;
use Psr\Http\Message\RequestInterface;
use Psr\Http\Message\ResponseInterface;

$sendXApiKey = fn (RequestInterface $request, callable $next): ResponseInterface => $next(
    $request->withoutHeader('Authorization')->withHeader('X-Api-Key', $apiKey)
);

$client = new Client(apiKey: $apiKey, requestOptions: ['middleware' => [$sendXApiKey]]);
```

Avoid the client's `extraHeaders` here. A request carrying its own `extraHeaders` replaces the client's set, and each `$client->beta` endpoint that needs a beta header carries them.

**3. Add a middleware in Ruby.**

```ruby
send_x_api_key = lambda do |req, nxt|
  next nxt.call(req) unless req.headers["authorization"] == "Bearer #{api_key}"
  nxt.call(req.with(headers: {**req.headers.except("authorization"), "x-api-key" => api_key}))
end

client = Anthropic::Client.new(api_key: api_key, middleware: send_x_api_key)
```

**4. Keep the Ruby lambda's first line.** When the Ruby SDK follows a redirect to another origin, it drops `Authorization`, and the key goes with it. A redirect from `http` to `https` on the same host counts as another origin. That first line passes a request without the key onward untouched.